**A routine that starts only when a person says so**

At a property management office, Dele keeps a text file of carefully worded instructions for drafting tenant notices. Staff copy from it into their Claude-based assistant several times a day. He wants the routine built in, and he wants it to start only when a staff member chooses, never at the model's or the app's initiative.

Prompts in the Model Context Protocol (MCP) fit this need. A prompt is a predefined workflow, and it is the user-controlled primitive: it is triggered by a user's action, and the user decides when it runs. The trigger is a UI interaction such as a button click, a menu selection or a slash command.

Dele defines the notice-drafting workflow as a prompt on his MCP server and offers it in the assistant through a slash command or a button.